**Q: Should my bash hook for Claude Code check the data it's handed, or can I use it as is? What would a check look like?**

Check it. As a security best practice, Anthropic's hook-development skill (plugin-dev toolkit) says to always validate inputs in command hooks, the hooks that execute bash commands. Its example validates the tool name:

```bash
#!/bin/bash
set -euo pipefail

input=$(cat)
tool_name=$(echo "$input" | jq -r '.tool_name')

# Validate tool name format
if [[ ! "$tool_name" =~ ^[a-zA-Z0-9_]+$ ]]; then
  echo '{"decision": "deny", "reason": "Invalid tool name"}' >&2
  exit 2
fi
```

After `set -euo pipefail`, the script reads stdin with `input=$(cat)` and extracts `.tool_name` using `jq -r`. The regex permits only letters, digits, and underscores. When the name fails the test, the script writes a deny decision to stderr and exits with code 2, the blocking error.